**Files saved by `/copy` in Claude Code**

`/copy` is a Claude Code command that saves files, such as `response.md`, in Claude Code's temp directory. On v2.1.361 or later, those saved files are subject to automatic cleanup: Claude Code deletes them once they are older than `cleanupPeriodDays`, the retention setting whose default is 30 days. Moving a file out of the temp directory is the way to keep it.